**Background compaction pattern (Claude API, Python)**

Background compaction runs an on-demand summary request (beta `compact-2026-09-04`) in a worker thread while the conversation continues. When the prompt passes a size you choose, submit the request on a copy of the history and note the message count. Ahead of a later turn, check whether it finished with `stop_reason == "compaction"`; if so, swap the summary in for exactly those messages and leave newer turns behind it. Below, `pool` is a `ThreadPoolExecutor` and `summarize` sends the `compaction={"type": "summarize"}` request.

```python
pending, held = pool.submit(summarize, system, list(history)), len(history)

# before a later turn
if pending and pending.done():
    summary, pending = pending.result(), None
    if summary.stop_reason == "compaction":
        history[:held] = [{"role": "assistant", "content": summary.content}]
```